`DISABLE_INTERLEAVED_THINKING` was added in Claude Code 1.0.1 to give users the option to opt out of interleaved thinking. The same version of Anthropic's terminal coding tool improved its model references so that they showed provider-specific names: Sonnet 3.7 for Bedrock and Sonnet 4 for Console. It also updated documentation links and OAuth process descriptions.